A team adopting Anthropic's On-Call Kit (anthropics/oncall-kit on GitHub) needs merge-queue triage guidance based on its own past incidents, and the Mine phase of `oncall-setup` drafts exactly that from the team's incident history. To show what such a document looks like, the kit ships a worked example with invented incidents from a fictional webshop-CI setting. That example lives at `skills/triage/references/merge-queue.md`. It carries one housekeeping instruction: "Delete this file if your on-call doesn't have this failure class."